**I'm new to CodeRabbit and saw that it's "Powered by Claude." Which parts does Claude actually run, and where would my team run into it?**

Two components of CodeRabbit, the code review platform in the Claude Marketplace, are powered by Claude: its context engine and its review harness. According to CodeRabbit's Marketplace listing, this works directly inside four kinds of tools your team uses: your Git environment, your IDE (integrated development environment), Slack and your ticketing tools. The listing also says the work is grounded in your own codebase and your team's conventions, so those are the reference points it draws on.